Gloria runs IT for an accounting firm whose staff use Claude on a Team plan. In late October 2026 two employees forwarded her news that Claude Haiku 4.5 was being dropped and asked whether they should stop relying on it.

Her answer can be short: the firm is not affected. On October 29, 2026, Anthropic removed Claude Haiku 4.5 from the model selector, the menu for choosing a model, only on the Free, Pro, and Max plans, in chat, Claude Cowork, and Claude Design. Claude Haiku 5.5 took its place on those plans. Team and Enterprise plans were left as they were, and Haiku 4.5 remains available on both. An employee who also keeps a personal Free, Pro, or Max account will see the difference there, since Haiku 4.5 is gone from that account's selector.